**I've been reading review output from the Claude Security plugin and keep seeing a one-word label in the middle of each attack-path line. As far as I can tell there are only three possible labels. Is that right?**

Yes, there are three. In the plugin's patch review brief, each attack path is reported as `1 | <kind> | <the request and the code it reaches>`, and `<kind>` is one word. The word `opened` marks a path that the change under review opens. The word `still_reachable` marks the finding's exploit when an attacker can still get to it by another route. The word `set_aside` marks a path that is pre-existing and unrelated to the finding; the brief treats such a weakness as a matter for a scan rather than an objection to the patch.